Someone looking for Claude Code usage on Claude Platform on AWS will find it in the general usage view, because no separate Claude Code screen exists there. Two related capabilities are currently absent from the platform: the Claude Code Analytics API and the Claude Code workspace with its automatic rate limits.